**We run Peoplevox, and a colleague said the Voila API plugin for Claude has documentation on connecting to it. Is she right?**

She is. Peoplevox is among the platforms named in the Claude marketplace listing for the Voila API plugin. Third-party integrations form one of the plugin's nine categories of endpoint documentation, and the listing says it covers "platforms like Sorted, Peoplevox, Mintsoft, Veeqo, and JD". The word "like" presents those five as examples. After installing the plugin, you can ask Claude for help with such an integration. The listing's own sample prompt for this kind of task uses a different platform from the same group: "Help me integrate Voila with Mintsoft".